"Signing in with Claude" names the feature that makes a Claude account usable as a login for another product. A product's users can both sign up for it and log in to it with the Claude account they have. Claude Platform OAuth, the service in which people approve a product's requests with their Claude account, powers the feature. That service is in beta, so its endpoints, parameters, and behavior can change, and it might not suit production use.